**Running a script inside a page with Claude's browser use tool**

Evaluating JavaScript within a webpage's own context is an opt-in capability of the Claude API's browser use toolset (`browser_toolset_20260801`). The script arrives in a parameter named `text`, your application's executor runs it, and the result sent back is the final expression's value, given as text. The member responsible is `javascript_exec`, one of four that are off until enabled in the toolset's `configs`. For the input below, the last expression is `a + 3`, so the returned text is `5`.

```json
{ "text": "const a = 2; a + 3" }
```